An event-planning agent on the Claude API negotiates schedules over many turns, writes long proposals, and scores differently when effort changes. Its developer can afford only a handful of repeat eval runs and must decide which configurations deserve them.

That decision is the job of the round-0 diagnostic, the profiling step that precedes a cost search over model tiers (rows) and effort levels (columns). A workload that is output-heavy, multi-turn and effort-sensitive, like this one, is expected to find its winner near the low-effort cells of the top rows, so the repeats go there. An input-heavy, single-shot, effort-flat workload gets its repeats budgeted for the bottom rows instead.

The diagnostic decides nothing about the starting point. Both kinds of workload enter the staircase walk (step down a tier on a pass, up in effort on a fail) at the highest cost-plausible new-generation tier at low effort.